**Numbered names for files dragged into a Cowork project**

A numbered name such as `notes (1).txt` is what Cowork gives a dragged-in file when the project's first folder already has a file called `notes.txt`. Files dragged into a Cowork project are copied to that first folder, and a copy never replaces a file that is already there. The numbering has an end: if that name and every numbered name up to `notes (19).txt` are taken, the file isn't copied.